**What Retrieve API Key is meant for**

Retrieve API Key, in Anthropic's Admin API, is intended for programmatic key management: code that looks up a single API key in an organization by its ID, using an Admin API key. It is called as `GET /v1/organizations/api_keys/{api_key_id}`. Someone who simply wants to view their own API keys, or create one, should open the API keys page in the Claude Console instead.